# What to watch after launch when the error rate tells you nothing

An error-rate graph can stay flat through a migration to Claude Sonnet 5.6 while the application changes underneath it. A lower default effort (for code coming from Claude Sonnet 5.5, Sonnet 5 or Sonnet 4.6), new token counts and discarded thinking blocks all arrive in successful Messages API responses. The signals below reveal more.

**Tokens per whole request.** Before launch, run a few complete requests on the old model and on Claude Sonnet 5.6 and compare usage. Do this even if you are leaving Claude Sonnet 5.5, Claude Sonnet 5 or Claude Haiku 5.5, whose tokenizer Claude Sonnet 5.6 shares. The API can add more or fewer tokens for your system prompt and tools.

**Repeated tool calls.** Count calls with the same tool and arguments inside one conversation. If you use context editing's `clear_tool_uses_20250919`, which clears old tool results, Claude Sonnet 5.6 isn't told in advance the way Claude 5.5 and earlier models are. It might go and get those results once more.

**Client-side timeouts.** These occur in your own stack. LiteLLM and other clients that wait for text must be prevented from timing out while Claude Sonnet 5.6 thinks, so track how often they abandon a call.

**Account and model per turn.** Log both for every stored conversation. Thinking blocks carry the model's reasoning between turns, and the API removes those written by Claude Sonnet 5.6 in two cases:

- The next model is anything other than Claude Sonnet 5.6 itself or Claude Opus 5.6.
- The request comes from an account that neither produced the blocks nor is linked to the one that did.

Alert on any replay that doesn't go through the conversation's original account.